**Claude's first reply on Bedrock was just a request to call my tool, so I figured I could throw it away and send only the tool's output. Is that OK?**

Keep that reply. With Claude on Amazon Bedrock, the initial response carrying the tool use request is an assistant message that holds a text part and a `toolUse` part, and it has to go into your message history before you add the tool results. That keeps the conversation history complete: the user's question comes first, then Claude's request for the tool, then the results that answer the request.

The Claude Academy Amazon Bedrock course handles this in Python with a helper it defines, `add_assistant_message()`, which adds Claude's response to the history. Call it once Claude's tool request arrives, and only afterwards add the user message containing the tool results.